**Q: Can I paste `http://10.0.12.7:9000` into the claude.ai connector dialog? That's the address I gave my `search` route on our Claude Enterprise MCP tunnel.**

No. That internal URL belongs under `routes` in the proxy config. The custom connector gets a URL on the tunnel's domain, assembled from three pieces:

1. The route name, which becomes the first label of the hostname.
2. The tunnel domain, shown on the tunnel's page in claude.ai.
3. The path that your MCP server uses.

A route named `docs` whose server answers on `/mcp` becomes `https://docs.abc123.tunnel.anthropic.com/mcp`. If your tunnel had that same domain and your search server also used `/mcp`, its URL would be `https://search.abc123.tunnel.anthropic.com/mcp`. Substitute your own domain and path.